A backend developer at a fitness studio serves the class-booking app from Express.js. Instructors complain that virtual backgrounds are missing in the meetings embedded on the site. Virtual backgrounds in the Zoom Meeting SDK Web require SharedArrayBuffer, a web API for shared memory in JavaScript, which in turn needs cross-origin isolation headers from the server. For Express.js, the Zoom plugin's SharedArrayBuffer guide adds them with middleware:

```javascript
app.use((req, res, next) => {
  res.setHeader('Cross-Origin-Opener-Policy', 'same-origin');
  res.setHeader('Cross-Origin-Embedder-Policy', 'require-corp');
  next();
});
```

The function sets `Cross-Origin-Opener-Policy` to `same-origin` and `Cross-Origin-Embedder-Policy` to `require-corp` on the response, then calls `next()`. The guide says these two headers belong on all responses from the server.